Passing an `Optional` or a `null` as a request's base URL is ruled out in the Claude API Java SDK release for API version `2026-10-21`. The builder overload that took `Optional<String>` has been removed, and the one that takes a `String` no longer allows `null`. Reading works with the same type as before, but the result is always present:

```java
String baseUrl = request.baseUrl(); // never null
```

Both the builder method and the getter are named `baseUrl`, and they belong to `HttpRequest`.